A contributor to the Model Context Protocol (MCP) can hold standing in a single Working Group while having no org-wide Member role, and the reverse is possible too. Two separate statuses with similar names explain this. The organization-wide one is "Member" on the MCP Contributor Ladder. The group-specific one is "WG Member", a participation tier that SEP-2149, the Final governance proposal created 2025-01-15, defines for sustained contributors with demonstrated expertise in a particular group.